# Release checklist for a Claude Platform OAuth integration

Work through these items before real customers link an organization. Claude Platform OAuth is prerelease software, might not suit production use, and can change during the beta.

**Authorization requests**

- [ ] Every request carries `state` and a PKCE challenge, and any `user_profile_id` names an active user profile in your organization. Otherwise expect `invalid_request`.
- [ ] Only scopes allowed for the app are requested, and a refresh of a billing connection omits `scope`. Both mistakes return `invalid_scope`.
- [ ] The product has a visible way to start over. A `request_uri` from the pushed authorization request (PAR) endpoint that has expired or been used leads to an error page on `auth.claude.com`, with no redirect to your app. Starting over means sending a fresh PAR.

**Client authentication**

- [ ] The team can open the app's **Client authentication history** in the Claude Console. When PAR or token calls return `invalid_client`, for an unknown client ID or a client assertion that failed a check, it shows which check failed.
- [ ] The runbook notes the gap: revocation calls aren't in that history, so there you compare the assertion with the required claims yourself.

**Retries**

- [ ] `429` and `5xx` responses without a string `error` from the PAR and token endpoints are retried by your code, with backoff and never sooner than `retry-after` allows. Your HTTP library's built-in retries might skip them. `501` is excluded, and refreshes follow their own failure handling.

**Revocation**

- [ ] Each request sends exactly one of `token`, `connection_id` and `user_profile_id`, with a well-formed ID and no credential in the URL query string. Anything else gets `invalid_request`.
- [ ] `unauthorized_client` from this endpoint is routed to Anthropic support or your Anthropic account team, because the app isn't set up for the request.